Jonas maintains infrastructure for a small analytics team. His coordinator agent is allowed to call itself, and he learns that a colleague swapped that entry for a different agent without using Terraform. His next plan reported no change to it.

This is documented behavior of the `anthropic_beta_agent` resource in the Anthropic Terraform provider. Each entry of `multiagent.coordinator.agents`, the list of agents that a coordinator may spawn as session threads, has three optional nested blocks: `advisor`, `agent` and `self`. The `self` block allows recursive self-invocation and has no attributes, so it is written empty:

```terraform
multiagent = { coordinator = { agents = [{ self = {} }] } }
```

If a `self` entry is replaced with another agent outside Terraform, the plan does not show the change. Jonas therefore cannot treat a clean plan as proof that the entry still points at the coordinator itself.